Every tool in the Claude Agent SDK workshop (the Python repo anthropics/agent-sdk-workshop) is backed by static JSON stored in the repo, with no external APIs behind it. For that reason a new breakout, one of the use-case exercises under `02-breakouts/`, has to bring its own mock data. The format is JSON, and its structure is not up to the author: the data has to match shapes that the repo already defines. Those shapes are laid out in `freeform/data/README.md`.